**Q: Quick shortcut idea: my Claude Desktop on 3P credential helper needs a client secret, so can I add it to `inferenceCredentialHelperArgs`?**

Don't do that. `inferenceCredentialHelperArgs` is the array of arguments that Claude Desktop on 3P passes to the credential helper, the executable that prints the inference token, and those arguments aren't private. They appear in the diagnostic report, and they're visible to other processes on the device.

Have the helper fetch any secret itself when it runs. Use the arguments for values that aren't sensitive, such as which environment or tenant the user belongs to:

```json
{
  "inferenceCredentialHelperArgs": ["--environment", "production"]
}
```